**Q: I've run infrastructure for years, and real fixes are rarely one call. You inspect, diagnose, then change config. How does Claude's Railway connector cope with work that takes several steps?**

For complex, multi-step operations, the Railway connector includes a tool called `railway-agent`. It is a conversational bridge to Railway's own infrastructure agent, so Claude can talk to an agent that belongs to Railway. That infrastructure agent can inspect services, diagnose failures, and apply configuration changes on your behalf, which matches the sequence you describe. The connector gates destructive actions behind explicit confirmation, and everything is scoped to the projects and workspaces that your Railway account can access.